A file called "report.pdf" says nothing about its subject or the period it covers, while "Q4-2025-Sales-Report.pdf" states both. When uploading documents to the knowledge base of a Claude project, meaning the collection of files that Claude draws on for chats in that workspace, the second style is the recommended one. The best practice for projects that this illustrates is naming documents descriptively.